For a conference-planning assistant that checks venues, compares quotes, and drafts schedules, a developer wants deep reasoning on some steps and none on others. The candidate platforms are Claude Models on Google Cloud (Google managed), Microsoft Foundry (hosted on Anthropic), and Microsoft Foundry (hosted on Azure), and the first design uses Managed Agents.

Adaptive thinking suits the job, because Claude decides for each request whether to think. On all three platforms, however, the Messages API is the only API listed for it; Managed Agents is not listed. The developer therefore builds the tool loop on the Messages API with `thinking` set to `{"type": "adaptive"}`. Claude can think before the first tool call, after any result, or not at all.

Managed Agents, where adaptive thinking is always on, is listed for the Claude API, Claude Platform on AWS, and Claude Models on Google Cloud (Anthropic managed).